**Reading a self-hosted runner's current state**

To learn which runner you reached, how many sessions are active, and how its polling is going, read the JSON that a Claude Code self-hosted runner returns with its health check. The runner executes cloud sessions on your hosts in the Team and Enterprise public beta of self-hosted environments. Identity is in `runner_id`, shaped like `ccrunner_...`, and the session count is in `active_sessions`. Polling shows up in `last_poll_at`, `last_poll_age_ms`, and, from Claude Code v2.1.347, `connected` and `last_error`. These fields and `status` make up the body of `GET /healthz`.